# Code review: typed blocks and missing limits in a Rust MCP client

A contributor adapts the Rust client from the Model Context Protocol (MCP) "Build an MCP client" tutorial (docs version 2026-07-28), which calls `claude-haiku-5-5` over the Anthropic Messages API. The patch proposes this type and deletes the constants for limits:

```rust
#[derive(Serialize, Deserialize, Clone)]
struct TextBlock {
    text: String,
}

#[derive(Serialize, Clone)]
struct Message {
    role: &'static str,
    content: Vec<TextBlock>,
}
```

**Comment 1: restore raw blocks.** `TextBlock` models one field, and reserialising through it drops everything it does not model. When the client returns an assistant turn on the following request, Claude requires its blocks unchanged, down to the `signature` on a thinking block. The original uses `serde_json::Value` on purpose, with `role` set to `"user"` or `"assistant"`:

```rust
struct Message {
    role: &'static str,
    content: Vec<Value>,
}
```

**Comment 2: restore the round limit.** `MAX_TOOL_TURNS` bounds the rounds of tool calls that one query may take, and its value is 10.

**Comment 3: restore the API settings.** The client makes its own HTTP calls, so it defines the base URL, the API version and a timeout:

```rust
const MAX_TOOL_TURNS: usize = 10;

const ANTHROPIC_API_BASE: &str = "https://api.anthropic.com";
const ANTHROPIC_VERSION: &str = "2023-06-01";
const REQUEST_TIMEOUT: Duration = Duration::from_secs(120);
```

The two limits measure different things. The 120 seconds apply to each request sent to the Messages API, while the 10 rounds apply to a whole query.